**Avoiding duplicate accounts between a product and its connector**

A person signs in with Claude on a developer's product, later clicks **Continue with Claude** while adding the connector, and winds up with a second account. In the beta of signing in with Claude, this can happen when the product and the connector use separate Claude Console OAuth apps. Sharing one app between them is the recommended setup. The cause of the duplication is the identifier `sub`, which differs per app for the same person.